Rafael, a QA lead, has reached the stage of a migration where parallel agents repair failing tests in a scheduling application. He assumed each agent would rerun the suite after every change, and he is checking whether that is the intended workflow.

It is not how the Claude Code Migration Kit sets up Step 6. The kit's test deny rules in `settings.json` apply the same logic it uses to ban the compiler from the translation loop. Fixers, the agents that repair failures, work read-only from failure evidence. Only the build daemon re-runs tests.

To get this behavior, Rafael re-activates the test denies in `.claude/settings.json` for Step 6's fix loops. Because the deny list is a template, he also substitutes his project's actual test commands so that the rules match what his fixers might otherwise run.